Forms, tracking, redirects, indexing, mobile performance and the page templates of the CMS (content management system) are the parts of a Webflow site that one Claude marketplace plugin says it reviews. Its listing on claude.com gives these six items as the scope of the review. That plugin is Webflow SEO & Lead Generation – Automations.app.